**Q: I thought 401 only meant a typo'd or revoked key. Is there another way to get it when signing out a Claude Enterprise member?**

There is. The beta Admin API endpoint `POST /v1/organizations/users/{user_id}/sign_out` returns 401 for a missing, invalid or deleted key, and also for a key that was created for a parent organization and isn't bound to one organization. A key can be copied perfectly and still fail for that last reason. A `write:members` key works only in the organization where it was created, so each linked organization needs its own, created by that organization's primary owner.

A scope problem looks different: a key that lacks `write:members` gets 403, not 401.